**EFS bucket ownership: how a project's buckets are attributed**

Enterprise Frontier Safeguards (EFS, beta) buckets in any single Google Cloud project must all belong to one organization. A bucket that a platform sets on an end customer's user profile is attributed to the platform, even though the customer holds it. So if some other organization had EFS buckets in that project within the last 33 days, the end customer has to use a separate project. The other organization could be a different platform's or the end customer's own.